A Mac fleet administrator once deployed a profile for Claude Code that included a cleanup period for old conversations, then forgot about it. Developers rely on months of Code history in Claude Desktop, and he is reviewing an update before it reaches them.

That profile needed attention. In Claude Desktop v19.9903.0 (2026-12-10), Claude Code on macOS began applying settings under `Settings` in a `com.anthropic.claudecode` profile. The release warned about one key in particular: a `cleanupPeriodDays` value there permanently deletes older Code conversations, so administrators were to remove it before computers updated.

He opens the `com.anthropic.claudecode` profile, looks under `Settings`, and deletes `cleanupPeriodDays` before any Mac updates. The order matters because the deletion is permanent. He also reads the other entries under `Settings`, since Claude Code on macOS applies those too from this version.